`event_start` and `event_delta` are preview events in Claude Managed Agents that exist only on the event stream. Each carries only the `id` of the event that it previews. Persisted session events are different: all of them carry `id`, `type` and `processed_at`. The `processed_at` value is an ISO 8601 timestamp that is set when the event finishes processing.